Claude Opus 4.1 falls inside every group of extra steps for migrating Messages API code to Claude Fable 5.2. There are four groups, labeled Claude Opus 4.7 or earlier, 4.6 or earlier, 4.5 or earlier, and 4.1 or earlier. They stack, so a project applies each group whose label covers its current model. Claude Opus 4.1 code therefore works through all four, Claude Opus 4.6 code through two, and Claude Opus 4.7 code through one. Claude Opus 4.8 is newer than every label and needs none of these extra steps, although its own migration changes still apply.